A wedding-planning platform wakes its on-call engineer whenever the automated plugin repository check fails, and many of those alerts clear on their own by morning.

In the Claude Enterprise Plugins API, eight marketplace validation report codes point to passing conditions, where the same `validate_repository` or `validate_archive` request might succeed later. The checker can try again on these before alerting anyone:

```python
TRANSIENT = {
    "marketplace_host_rate_limited",
    "marketplace_host_server_error",
    "marketplace_host_timeout",
    "marketplace_host_unreachable",
    "marketplace_repo_access_denied",
    "marketplace_sync_transient_fetch_budget_exhausted",
    "marketplace_validate_network_error",
    "marketplace_validate_deadline_exceeded",  # usually
}
```

The final code, reported when validation does not finish within 120 seconds, is only usually transient, so repeats of it deserve a human look. Because these codes arrive inside a successful response and not as HTTP errors, the retry logic has to read the report. Retries also count against the limit of 10 validations a minute per organization, shared by both endpoints.